**So I trimmed my MCP tool's output down to about 5 MiB to get under the limit, and the error went away. Great! But the agent still seems to miss records near the end. Shouldn't it have everything now?**

Not necessarily. On self-hosted Claude Managed Agents, getting under 8 MiB means the Model Context Protocol (MCP) response is no longer refused for its size. It doesn't promise that the model reads the whole thing. Long results are shortened, and the model might read only part of one, even though your server can store up to 8 MiB.

A 5 MiB result therefore passes the size check and can still reach the model incomplete. If the agent needs specific records, design the tool so that a call returns just those records.